Gaps have appeared in a nonprofit's monthly summary of Claude activity, always around the moments its loader was told to slow down. The loader treats any response, successful or not, as a finished page and moves its saved position along.

That handling is wrong for the Claude Compliance API. A pagination cursor marks where the next page of results begins, and a request that ends in a 429 returned no data. The cursor from the last successful page is therefore still the correct one and must not be advanced. The loader should keep that cursor, wait the number of seconds in the `retry-after` header (or, if the header is absent, back off exponentially from 1 second, doubling up to 60 seconds), and repeat the request. It should save a new cursor only after a page has actually arrived.